**Q: As a literacy coach, I worry about reading groups becoming permanent. What does the `k12-lesson-differentiation` skill's ELA plan say about how students are placed?**

The skill's ELA teacher plan has a Flexible Grouping section with three parts. It gives the current tier assignments. It states the evidence or basis for placement, such as a prior writing sample, an oral reading fluency (ORF) score or an exit ticket on a standard. With no such evidence, it can say "Default profile applied — no diagnostic data available".

The third part addresses your concern: `k12-lesson-differentiation` requires an explicit statement that groups are revisable after the formative check.